**A 16-tool recruiting plugin**

Sixteen tool names appear on the Claude marketplace entry for a plugin that describes itself as "The AI platform for recruiting." The list opens with `get_user_context`, followed by `search_conversations`, `group_conversations` and `get_chart_data`, while `get_enrichment_status` comes further down. All of these belong to Metaview, which can be added to Claude from that entry.